**Q: Am I right that Claude Code permission rules can now target a single argument of an MCP tool, and not only the tool as a whole?**

That's right, for deny rules and ask rules. Claude Code 2.1.352 added support in settings files for deny and ask rules on one parameter of an MCP tool, meaning a tool supplied by an MCP server. The rule names the tool and then gives the parameter and a pattern in parentheses. Anthropic's changelog gives this example:

```
mcp__github__create_pull_request(repo:acme*)
```

Here the tool is `mcp__github__create_pull_request`, the parameter is `repo`, and the pattern is `acme*`. The 2.1.352 addition covers one parameter, and the rule types it names are deny and ask.